`settingSources: []` disables filesystem settings in the TypeScript Agent SDK. The `settingSources` option lists the settings files that `query()` should load, so an empty array means that user, project and local settings are not read from disk. Inputs that `settingSources` does not control are still read.

```typescript
import { query } from "@anthropic-ai/claude-agent-sdk";

const result = query({
  prompt: "Analyze this code",
  options: { settingSources: [] }
});
```